**The work item's secret in self-hosted Claude Managed Agents sandboxes**

Claude Managed Agents (beta, header `managed-agents-2026-04-01`) can run sessions in sandboxes that you host. A worker is the process that runs a session's tool calls, and a work item is the unit that gets claimed from an environment's queue. A claimed work item can include a credential that Anthropic issues for that one session, in a field named `secret` (`Secret` in C# and Go). When the field is present, the worker running the session uses it to authenticate. Mounting memory stores requires it as well.

Whether you handle the secret depends on where the claim happens. Some workers claim a session and run it within a single process. `EnvironmentWorker` started with `run()` (`Run()` in Go) works this way, and so does `ant beta:worker poll` when `--on-work` is omitted. These workers hand the secret along without help. Forwarding becomes your job only when code you wrote stands between the claim and the worker.

A spawn script is one such case. `ant beta:worker poll --on-work ./spawn.sh` writes the work item as JSON to the script's standard input. The script extracts the `secret` field and places it in the sandbox's environment as `ANTHROPIC_WORK_SECRET`.

An SDK poller is the other case: `work.poller()` in Python, `new WorkPoller()` in TypeScript, or `environments.NewWorkPoller()` in Go. Every claimed item exposes `secret` (`Secret` in Go), and there are two ways to deliver it:

- Set `ANTHROPIC_WORK_SECRET` in the sandbox's environment.
- Supply it as an argument: `work_secret` to `handle_item()` in Python, `workSecret` to `handleItem()` in TypeScript, or `WorkSecret` to `HandleItem()` in Go.